**Q: Our app already has `docs:write:admin` for Zoom Docs. That should cover deleting files as well, shouldn't it?**

No. Among Zoom's classic OAuth scopes, deletion of a Docs file has scopes of its own: `docs:delete` and `docs:delete:admin`. The Zoom plugin's classic scopes reference, in the anthropics/knowledge-work-plugins repository, describes both as "Delete a file", and each one is associated with a single API, also named "Delete a file".

That API does not appear under `docs:write:admin`, whose listed APIs are "Create a new file" and "Modify metadata of a file". For an app that removes Zoom Docs files, the scopes that list the delete call are `docs:delete` and its `:admin` variant.